Directory grouping in Claude Code's agent view changes where a dispatched prompt goes. Agent view, in research preview and opened with `claude agents`, switches between grouping by state and grouping by directory with `Ctrl+S`. While sessions are grouped by directory, dispatching sends the prompt to the directory of the selected row, so you can select a group and dispatch into it without retyping the path.